`ListResourceTemplatesResult`, the Model Context Protocol (MCP) 2026-07-28 result for `resources/templates/list`, appears below with one template, a pagination token in `nextCursor`, a cache hint of 3600000 milliseconds in `ttlMs`, and a `cacheScope` of `"public"`. The template gives the URI pattern `file:///{path}` and a 48x48 PNG icon.

```json
{
  "resultType": "complete",
  "resourceTemplates": [
    {
      "uriTemplate": "file:///{path}",
      "name": "Project Files",
      "title": "📁 Project Files",
      "description": "Access files in the project directory",
      "mimeType": "application/octet-stream",
      "icons": [
        {
          "src": "https://example.com/folder-icon.png",
          "mimeType": "image/png",
          "sizes": ["48x48"]
        }
      ]
    }
  ],
  "nextCursor": "next-page-cursor",
  "ttlMs": 3600000,
  "cacheScope": "public"
}
```